**`ToolSearch` in the Claude Agent SDK**

`ToolSearch` is the built-in discovery tool of the Claude Agent SDK, the package that embeds Claude Code's agent loop in Python and TypeScript applications. It finds tools dynamically and loads them on demand. This replaces the alternative of preloading all of the tools. `ToolSearch` belongs to the same built-in tool set that powers Claude Code.